**Run, read, multiply: projecting eval cost**

"Run, read, multiply" summarizes how the cost of a full eval of a Claude app is projected. First a pilot, a small trial run of the eval, is executed, and only after the eval's owner has explicitly approved the first paid call. Next its `usage` is read. Finally those figures are multiplied up to the size of the full eval. The pilot supplies the numbers; a survey of historical logs does not.